**Briefing: approval steps in Conversations & SMS for GoHighLevel**

**Subject.** Conversations & SMS for GoHighLevel is a MakeBox plugin in the Claude marketplace. It brings any GoHighLevel conversation into the chat, where a user can read a summary of the full thread, respond by SMS, email or another channel, comment for the team, apply saved templates, schedule messages and export a period.

**Contents.** The plugin's connector is named Makebox Ghl and connects to mcp.makebox.ai. Eight skills, or named tasks, come with it: summarize-conversation, reply-in-conversation, use-message-templates, schedule-message, comment-for-team, tidy-inbox, export-messages and more-gohighlevel-tools.

**Approval.** The phrase "after approval" appears in the descriptions of several skills. Two of them show how the condition applies to different kinds of action.

- *Sending a template.* The use-message-templates skill works in a stated order. It finds a saved GoHighLevel SMS or email template, fills it with the details of one customer, and shows the result. The message is sent after approval. Its description says to use it when someone asks which SMS templates or snippets they have.
- *Changing the inbox.* The tidy-inbox skill changes the status of conversations rather than sending anything. It marks them as read or unread, and it adds or removes stars. The change can cover one conversation or many and is made after approval. The description adds a second condition, which is that the skill does this without hiding messages that still need an answer.

**Scope.** The two skills differ in how much they touch at once: a template is filled for a single customer, while tidy-inbox can act on many conversations.